**Feature-flag fetching off: session and interface features lost**

Feature-flag fetching lets Claude Code retrieve the flags from Anthropic that enable some features. When it's off, you can't:

- Turn on mobile push notifications in `/config`.
- Have `claude --cloud` upload your local repository.
- Use computer use from the CLI.
- Archive a session from the session picker.
- Save an auto-compact window for cloud sessions from the terminal or VS Code.
- Turn on the You should know mod.
- Use channels.
- Use the effort level keyboard shortcuts with a Claude subscription or Anthropic API key.